**Is `len(controls)` the denominator for a pass rate from the Compliance API's Security posture response?**

Not if you want to count like the summary line on the Security posture page, which says how many controls passed out of how many the page counts. The response holds no score and no counts, so you compute both numbers. Passed is every entry with `rating` `passed`. The total is every entry rated `passed`, `failed` or `not_attested`, minus those whose `status` is `attestation_not_enabled`. In Python, with the parsed JSON in `body`:

```python
controls = body["controls"]
passed = sum(c["rating"] == "passed" for c in controls)
total = sum(
    c["rating"] in ("passed", "failed", "not_attested")
    and c["status"] != "attestation_not_enabled"
    for c in controls
)
```

The figures can still differ from the page's, for example because the response leaves out some controls.